**Usage credits and Owner approval for faster Claude Fable 5.2 output**

Subscribers who want Claude Fable 5.2 output at up to 2.5 times the speed should know two things. On subscription plans, the faster option draws on usage credits. For Team or Enterprise, an Owner must switch it on before it can be used. These terms apply to Fast mode, which Anthropic announced for Fable 5.2 on November 9, 2026.